# Why output tokens can exceed the limit in a Claude batch request

A request in the Claude Message Batches API can report a `usage.output_tokens` value higher than the token limit it set. This can happen when the request uses server tools, which may lead to several calls to the requested model, because the cap is counted per call and not across the whole request. Generation can also end short of the cap, and the highest value allowed depends on the model. The cap in question is the `max_tokens` field inside the request's `params`.